**My MCP client calls `tools/list` on an older server and the result has no `ttlMs`. How long should I cache it?**

Assume a `ttlMs` of `0`. SEP-2549, "TTL for List Results", is the Final, Standards Track Model Context Protocol proposal (created 2026-04-09) that added `ttlMs`, the number of milliseconds a result counts as fresh. It says that when the field is missing, clients SHOULD default to `0`, meaning immediately stale, and rely on their own caching heuristics or on notifications such as `notifications/tools/list_changed`. The rule is there for backward compatibility: it matches how clients behaved before the proposal. SEP-2549 is preserved as a historical record of the accepted design, so the current MCP specification is the authority on requirements.